`/policy-diff` is a skill in the regulatory-legal plugin, also called the Regulatory Counsel plugin, which Anthropic publishes in its GitHub repository anthropics/claude-for-legal. The skill takes one specific regulatory change and compares it against an organization's indexed policy library. It identifies which policies the change touches and describes the gap between "what the reg now requires" and "what the policy says."